`"drop_block"` is a value of `prefix_mismatch_behavior` that makes the API discard an invalidated thinking block sent to Claude Fable 5.2, where the request would otherwise fail with a 400 error. A thinking block becomes invalid when content ahead of it changes between requests. Three kinds of code cause that: code that edits earlier messages, code that rebuilds `system` or `tools`, and code that compacts the conversation on the client. The thinking blocks located after the changed content are the ones affected.